The model scope of `audit-xls`, a skill in the earnings-reviewer plugin of Anthropic's anthropics/financial-services repository, is its deepest audit. It is meant for DCF (discounted cash flow), LBO (leveraged buyout), 3-statement, merger, comps or any integrated financial model before it goes to a client or IC (investment committee). Model-integrity checks run only at this scope. The skill first has Claude identify the model type as DCF, LBO, 3-statement, merger, comps or custom, and then run the appropriate checks.